On Monday morning Tomasz, an account director, needs a status report that does not exist yet. The material is scattered across his CRM and three Slack channels. He opens a blank Word document, looks at the Claude add-in there, and wonders whether this is the right place to begin.

Claude Cowork is the better fit. The rule for choosing between Cowork and Claude in Microsoft 365 (the add-in inside Word, Excel, PowerPoint and Outlook) is to reach for Cowork when the work pulls from many sources and ends in a deliverable. Tomasz's report is exactly that case. Building a brief from twenty source files is another, and so is running a workflow on a schedule. The add-in is for working in the Office files themselves, so it becomes useful once Tomasz has a draft open and wants to edit it in place.